**My numbers are in a spreadsheet, the background is in a Word doc, and the request came by email. Do I need a separate Claude conversation in each app before building my slides?**

One conversation can cover all of it. Claude for PowerPoint, the Claude add-in for PowerPoint, shares context with Claude for Excel, Claude for Word, and Claude for Outlook. That lets a single conversation span your open deck, workbook, document, and inbox, which matches the four places your work sits. The guide "Work across M365 apps" explains the feature further.